**Can one call both summarize and answer?**

*To save a round trip, I'd like to append the user's new question, switch on compaction, and get the summary plus Claude's answer in one response. Will that work?*

It won't. In on-demand compaction, a beta feature of the Claude API enabled with the `compact-2026-09-04` header, a request with `"compaction": {"type": "summarize"}` is separate from your conversation turns. Claude does not respond to the final message, even when that message is a direct question from the user. The question is summarized together with every other message you sent.

The response's `content` array holds exactly one item, a `compaction` block containing the summary and a signature. No reply text and no thinking come with it. To get an answer, make a second request that starts with the block and has the next turn after it.